So that a teacher can spot a mismatch with where the class is, Claude's lesson preview lists the prerequisite skills or key vocabulary the lesson assumes. The preview also shows the real student tasks in skimmable form, the exit ticket, and a bullet for each phase with its name, minutes and a one-line description. It opens with a line stating grade, topic and the anchor standard's code with a gist of ten words or fewer, plus a summary capped at 3 sentences. Names for phases, tasks, tiers and sections match the final plan. This is the quick draft in Anthropic's `k12-lesson-plan-creation` skill.